**We already send `user.define_outcome` to existing Claude Managed Agents sessions. Are the acceptance rules looser or stricter if I move it into session creation?**

The conditions are the same. A `user.define_outcome` event placed in `initial_events`, the array of events seeded when a session is created, is accepted under the same conditions as one sent to a session that already exists. The Define outcomes guide for Claude Managed Agents (beta) describes those conditions.

Keep two rejection cases of the create request in mind. The list may hold only one `user.define_outcome` event, and that event must include a `rubric`. Breaking either rule returns a 400 status, and because validation is all-or-nothing, no session is created.